The team behind a science tutoring app hears that a running clock can halve an agent's latency, and wants to know whether that applies to hard exam-style questions.

The technique has two parts: telling the agent that time matters, and showing it the elapsed time on every request. How much it saves depends on the workload. Anthropic measured a single Claude Opus 5.5 agent at `medium` effort. On the typical (median) task of the DRACO research benchmark, time fell by 47% and cost by 60%, while the average score was 4.1 points lower.

The gains elsewhere were smaller. The typical task took 14% less time on the HLE benchmark and 7% less on an internal physics set, where the score was 3.0 points lower. The tutoring team should therefore not budget for the DRACO figures, and should check time and score on its own questions first.